Real customers schedule pickups through a laundry service's connector in Claude, and the developer needs somewhere else to try registration for newcomers.

Sign-up from a connector requires a test server, which is a copy of the connector and its authorization server that the listing doesn't use. That server gets its own OAuth app in the Claude Console:

1. Create a separate app of the same client type as the main app. If the main app is a confidential client, the test app is one too.
2. Set it up the same way, but use the test server's redirect URI.
3. Give the test server the test app's client ID.

The test app doesn't need to be published. Signing in with Claude is a Beta Service that can change and might not be suitable for production use.